**Three ways a Claude prompt edit ends in no cost change**

Flat results are common when a team edits a Claude app's prompt to save money, and they have different causes. The cases here come from representative benchmark evals and are worth re-measuring locally.

The first kind follows the removal of text the model was ignoring. An engagement census counts, in existing transcripts, the artifacts an instruction asks for, after subtracting the prompt's own mentions of each marker. When that corrected count is near zero, the instruction was triggering nothing and cost almost nothing while cached, so its deletion leaves the bill where it was.

The second kind comes from an ablation and is a useful answer. Two eval cells are enough: one runs the cleaned opener, and the other runs that opener with the suspect block added. Applied to a forced-reasoning ritual, this produced costs within 2% and an exact tie on the held quality gate, the metric the team had committed to preserving. The block was not load-bearing at the scale the test could detect. A caveat belongs with that verdict, since the partial-credit diagnostic did move. "Tied" described one metric and not every metric.

The third kind follows an added directive that worked. A 650-character instruction changed behavior exactly as its author predicted, yet cost tied, because the directive's tokens were paid for on every request and canceled the gain. Observing the intended behavior does not establish a saving.